An internal tool used once in the morning and again after lunch leaves several hours between Claude API calls that share the same system prompt. No cache lifetime on offer spans that distance, because the longest TTL (time-to-live) in Claude prompt caching is 1 hour. The team behind such a tool has a choice: tolerate a cold cache miss on each return, or re-warm the entry on a schedule, a practice called pre-warming.